**Q: Own the workspace, no Claude Tag record for it. How do I trigger one from code?**

Send a Set Up Slack Channel request for any channel in that workspace. In the Claude Tag API (beta, Claude Enterprise organizations only), your first such request also sets up the workspace, meaning that Claude Tag creates a settings record for it. The request requires Slack's own workspace and channel IDs. The other trigger involves no code: Claude's first use in the workspace sets it up too.

Both routes apply to a workspace that your organization owns. Set Up Slack Channel is the only endpoint that sets up a workspace, and the API has no endpoint that removes one, so your script can't undo the workspace setup afterward.